`claude_code_runner_deleted` is a Claude Compliance API activity type, returned by `GET /v1/compliance/activities`, that records a Claude Code self-hosted runner being forcibly removed from its pool. Sessions assigned to that runner are returned to the pool queue. The exception is a session that had already been requeued repeatedly, which is marked stuck instead of being requeued again.